**Once the employment-legal plugin stamps its header on my investigation memo, it's privileged, right? And what else shouldn't I count on it for?**

The header alone doesn't do that. The internal-investigation skill in Anthropic's claude-for-legal employment-legal plugin states that it does not guarantee privilege, because privilege depends on how the investigation is structured and not on how the memo is labeled.

Two other stated limits are worth knowing. The skill does not make disciplinary decisions: it supports the attorney's findings, not HR's action. Nor does it process documents it cannot read. When files arrive in formats that cannot be parsed, Claude is told to flag them for manual review.